A startup founder is deciding whether to rely on polling-based long-running tool calls in his MCP product. Seeing the feature labeled an extension, he suspects it is being sidelined.

The Tasks Extension proposal for the Model Context Protocol, SEP-2663 (created 2026-04-27), states a different intent. Tasks, which let a server return a handle that the client polls for a result, are described as a foundational building block expected in future protocol versions. Making them an official extension gives the feature time to incubate and change in response to real-world implementation feedback, free of the core specification's release cadence. Once the extension has stabilized and gained broad adoption, it is intended to be promoted into the core protocol. He can adopt it while expecting the design to keep evolving, and he should track the current MCP specification and changelog, which supersede the Final SEP.